**Turning a Python function into a Claude tool**

Suppose an application already has an ordinary function, such as one that adds two integers, and wants to offer it to Claude as a tool. In the Anthropic Python SDK, one decorator placed above the function does this: `@beta_tool`. Code that uses the async client needs two changes: write the function with `async def`, and swap the decorator for `@beta_async_tool`.

```python
from anthropic import beta_tool

@beta_tool
def sum(left: int, right: int) -> str:
    """Adds two integers together.
    Args:
        left (int): The first integer to add.
        right (int): The second integer to add.
    """
    return str(left + right)
```